In the `ant` CLI, `beta:vaults:credentials create` adds a `wag` credential to a Claude Managed Agents vault for workload authorization grants, a Claude API beta that requires requesting access. It takes `--vault-id`, `--display-name` and `--auth`:

```bash
ant beta:vaults:credentials create \
  --vault-id vlt_011CZkZDLs7fYzm1hXNPeRjv \
  --display-name Tickets \
  --auth '{type: wag, mcp_server_url: "https://mcp.example.com/mcp", scope: "tickets:read"}'
```

Avoid sending `auth` through standard input, where some `ant` releases drop `scope` silently.